Two freelance developers planning an inventory tool disagree about where to keep the data shapes that both the browser code and the server code use. `BUILD_PLAN_TEMPLATE.md`, the planning template in the archived repository anthropics/riv2025-long-horizon-coding-agent-demo, settles this for projects that follow it. Its architecture note says to structure the project as a monorepo, a single repository for all the code, with four directories:

```
shared/          - Shared types/schemas (source of truth for API contract)
frontend/        - Client application
backend/         - Server-side handlers
infrastructure/  - IaC definitions (CDK, Terraform, etc.)
```

The data shapes belong in `shared/`, because the template makes that directory the source of truth for the API contract, the types that both frontend and backend use. The `infrastructure/` directory holds infrastructure-as-code (IaC) definitions, with CDK and Terraform named as examples.